`invalid_client` on a refresh, when signing in with Claude (a Beta Service), doesn't always point to a failed client assertion. It can also appear because **Offline access** is switched off on the app's **Permissions** tab. If that setting is off, turn it on again. Refresh tokens that were still valid then resume working, so the app can use them as before.